**Worked example: naming a product from reference photos with Claude**

Suppose you have a photo of someone wearing trousers and want to know which of three styles they are. Claude can identify an object from examples: you include reference pictures in the prompt beside the picture in question, and Claude draws on them to answer. The Claude Cookbook's vision notebook (May 8, 2024) showed this through the Messages API and the Anthropic Python SDK, with `claude-opus-5-5` as the model in its code.

All four pictures travel in a single `user` message, since Claude can reason over multiple images at once. Each picture is a content block of type `image` whose `source` holds base64-encoded data and a `media_type`. The three references come first and the target comes last. A closing `text` block names the references in the order they appear and asks about the final image.

```python
import base64

def png(path):
    with open(path, "rb") as f:
        data = base64.b64encode(f.read()).decode("utf-8")
    return {"type": "image", "source": {"type": "base64", "media_type": "image/png", "data": data}}

message_list = [{
    "role": "user",
    "content": [
        png("wrinkle.png"),
        png("officer.png"),
        png("chinos.png"),
        png("officer_example.png"),  # the target
        {"type": "text", "text": "These pants are (in order) WRINKLE-RESISTANT DRESS PANT, ITALIAN MELTON OFFICER PANT, SLIM RAPID MOVEMENT CHINO. What pant is shown in the last image?"},
    ],
}]
```

In the reply that the notebook recorded, Claude described light gray wool trousers worn with brown leather shoes. It then judged from the texture and drape of the fabric that they appeared to be the Italian Melton Officer pants from the second reference image.